**Real status lines while Claude thinks**

A developer of a mobile meal-planning app rotates canned messages such as "Working on it" on a timer while Claude reasons about a week of recipes. The messages have no connection to what Claude is doing, and a paragraph-length summary wouldn't fit the small screen.

Thinking titles replace that workaround. They are short status lines that show users what Claude is working on while it thinks, and they are in beta on Claude 4 and later models.

To receive them, the app sends a streaming request with the `thinking-display-titles-2026-12-01` beta header and sets `thinking.display` to `"titles"`. The relevant fragment of the request is:

```json
"thinking": {
  "display": "titles"
}
```

Titles arrive in place of the thinking summary, so the app displays them where its timer messages used to appear.